Tomás ran a trial of his workshop exercise with colleagues from the sales team. The agent summarized an account correctly on the first try, everyone nodded, and nobody had anything to work on for the rest of the hour.

His exercise lacks a judgment call. In Anthropic's agent-sdk-workshop repository, each breakout is an agent for one use case that attendees improve, and every good breakout contains a scenario where the obvious move is wrong and a well-prompted agent catches it. An example is an account that looks healthy although its sponsor has left. That catch is the thing attendees iterate toward. Tomás should choose such a moment for his scenario while designing it, and write it into the breakout's README before he touches `config.py`.